# Decision guide: which Claude Enterprise settings are hard to undo?

Four settings need extra care during a Claude Enterprise rollout: domain claiming, organization topology, group structure, and data retention. They are hard to undo for different reasons, and the reason tells an admin what to check before committing.

| Setting | What it is | What happens when you change course |
|---|---|---|
| Domain claiming | Brings the personal accounts on the company's email domain into the organization | It cannot be reversed once it is on |
| Organization topology | How many organizations the company runs | Merging or splitting later means re-provisioning every affected member |
| Group structure | The groups that most controls attach to | Changing a live IdP-group-to-role mapping shifts access for every member it covers |
| Data retention | How long data is kept | The period can change at any time, but conversations already deleted under a shorter window are gone for good |

**Is the setting itself permanent?** Domain claiming is. Treat turning it on as a one-way step.

**Is the change possible but laborious?** That describes topology. A later merge or split can be done, at the cost of provisioning each affected member again.

**Does the change reach many people?** That describes group structure. An IdP-group-to-role mapping links a group in the company's identity provider (IdP) to a role, so editing a live one changes access for everyone under it.

**Is the setting flexible while its effects are not?** That describes retention. Lengthening the window later does not restore conversations that a shorter window already deleted.